**Q: In `/math-proof:siege`, if a round proves the missing statement for one more family of cases, that counts as progress, right?**

Not if the hard part stays open. From round ESC_ROUND on, the siege skill of the math-proof plugin (anthropics/claude-plugins-official) has its judge run a progress test on the chain, meaning the derivation of the goal from proved results plus one unproved "missing statement". Two outcomes fail that test. One is settling more of the objects while the hard part remains, so the statement merely narrows. The other is an equivalent reformulation of the statement. Both are kept in the running summary under Standing results, the list of durable proved results, but neither counts as progress on the chain.